Four results come back when Claude condenses a single trial's item-level analysis in the Clinical Trial Forecast skill. The long-form analysis document is returned as `analysis_markdown` and the compact trial card as `card_markdown`. Alongside them are a list called `key_facts` and a list called `gaps`. The prompt that defines this set of two documents and two lists is `trial_checklist_condense`, found in the anthropics/life-sciences GitHub repository.